**Tight on time here. Where do the numbers in Claude cost-search guidance come from, and can I skip measuring if they already point to an answer?**

They reflect measured behavior on representative benchmark evals, except where a figure is marked as a practitioner report. Their purpose is to help you anticipate the shape of results, so you know roughly what to expect before you start.

They don't replace measurement. A benchmark is not your application, so always re-measure on your own eval before you settle on a model, an effort level or a projected saving. Use the published figures to plan the search, and let your eval's results make the decision.